By default, a TypeScript Agent SDK application receives a result naming why Claude Code refused to start for only some of the `SDKStartupFailureReason` values, which leaves stderr and the exit code as the places to look for a startup failure. To get the result, with its `startup_failure_reason` field (Agent SDK v0.3.274 or later), for all of the values, add one variable to the `env` option with the value `1`. The variable is `CLAUDE_CODE_STARTUP_FAILURE_RESULTS`.